**What's the least painful way to give `ant` a multiline system prompt inline? Also, why do people put quotes around `YAML` in `<<'YAML'`?**

Use a heredoc, the shell construct that feeds inline text to a command's standard input. `ant`, the Claude API command-line tool, treats a YAML document on stdin as the request body. This creates an agent (a beta resource):

```bash
ant beta:agents create <<'YAML'
name: Research Agent
model: claude-opus-5-6
system: |
  You are a research assistant. Cite sources for every claim.
tools:
  - type: agent_toolset_20260401
YAML
```

The `system: |` block can hold as many lines as you need. As for the quotes, quoting the delimiter turns off variable expansion inside the body, so the shell doesn't substitute variables in your YAML.